**The chat is still listed, so its attachments must still be downloadable, right?**

*I can see the conversation through the Compliance API, but the attached file returns 404.*

A listed chat does not guarantee that its files survive. When a user deletes a chat in claude.ai, the files attached to it are usually deleted too, with some exceptions, while the chat itself remains listed. A populated `deleted_at` on the chat shows that a user deleted it.

In general, a file 404 with type `not_found_error` has two meanings: the file ID does not exist in an organization your key can read, or the file has been deleted. For a `claude_proj_file_...` ID, the ID may simply be outdated, because each save assigns a new one.